AWS Agents for DevSecOps is set up in two steps: install the plugin, then configure AWS credentials. After that, the user gives natural-language prompts in Claude Code. The plugin's listing offers four examples:

- "Investigate why my service is returning 500 errors"
- "Scan this directory for security vulnerabilities"
- "Run a pentest against my staging endpoint"
- "What's alarming in my Grafana dashboards?"